Moving a hook from `settings.json` into a Claude Code plugin requires no rewriting, because the plugin format matches the settings `hooks` object. Paste the hook under a top-level `"hooks"` key in a file at the plugin root, `hooks/hooks.json`:

```json
{
  "hooks": {
    "PostToolUse": [
      {
        "matcher": "Write|Edit",
        "hooks": [
          {
            "type": "command",
            "command": "\"${CLAUDE_PLUGIN_ROOT}/scripts/format.sh\""
          }
        ]
      }
    ]
  }
}
```

If the plugin's manifest declares more hooks under its own `hooks` key, Claude Code loads those together with the ones in the file.